Searching leads is one of the tasks that the Claude marketplace listing attributes to the lemlist plugin, and three of the listed tools relate to leads. Their names refer to a search, to filters and to pushing leads to contacts: `lemleads_search`, `get_lemleads_filters` and `push_leads_to_contacts`, in that order.